A research assistant on a sector team is interested in particular terms, such as "tariffs" or "inventory," in what public companies say and publish. He looks through the tools of the Quartr plugin in the Claude marketplace for anything dealing with terms of this kind. Quartr, described in its listing as financial data and AI infrastructure for company research, names three keyword tools:

```
list_keywords
create_keyword
update_keyword
```

The names correspond to three actions: `list_keywords` to listing keywords, `create_keyword` to adding a new one, and `update_keyword` to changing an existing one. These three appear at the end of the plugin's tool list, after the watchlist tools.